Asked what information his new feature handles, a product manager replies, "Just user data." The privacy lawyer across the table needs far more than that before anything can be drafted.

The pia-generation skill in Anthropic's claude-for-legal privacy-legal plugin says plainly that "user data" is not an answer and asks which fields. It tells Claude to get intake answers from the product team before writing any of the Privacy Impact Assessment (PIA), and to do it conversationally, since this isn't a form to send them. The "what and why" questions are:

- What is the feature, product or change?
- What problem does it solve for users?
- Which specific personal data fields does it touch?
- Is any of it new collection, or is it all data already held?
- Is the processing storage, analysis, sharing or automated decisions?

The skill describes a PIA as a conversation with the product team, captured.